**Q: I've always assumed support bots exist to keep customers away from human agents. Isn't Intercom's Fin built for that too?**

Intercom says it is not. Anthropic's case study on Intercom contrasts Fin, Intercom's Claude-powered AI agent, with other AI agents that focused on deflecting customer inquiries. Fergal Reid, VP of AI at Intercom, put it directly: "We never wanted to build a deflection engine that would just frustrate a customer and get in their way." The goal he described is resolution, meaning the customer's question actually gets answered. Reid said Intercom has "always believed that truly resolving customer questions is the better approach to customer support in the long run."